**Code review: a second variant for our Claude app eval**

This pull request adds a variant (a modified version of the app under test) to the eval that we built with `/claude-api build-eval`. The submitted directory looks like this:

```
v1-better-prompt/
  results.jsonl
  traces/
  change.md
```

One trace in it records a tool call as follows:

```json
{"role": "tool_call", "name": "get_quote", "content": {"symbol": "AAPL"}}
```

**Blocking: directory name.** The report builder reads directories named exactly `baseline` or `v<N>`. It will skip `v1-better-prompt` without telling us. Please rename it to `v1` and put "better prompt" in the first line of `change.md`.

**Blocking: tool call content.** In a trace, a `tool_call` turn holds its arguments as a pretty-printed JSON string, and here `content` is an object. The corrected turn, followed by the separate turn for the tool's output, is:

```json
{"role": "tool_call", "name": "get_quote",
 "content": "{\n  \"symbol\": \"AAPL\"\n}"},
{"role": "tool_result", "content": "{\"price\": 187.42}"}
```

Reasoning that preceded the call can go in an optional `thinking` field on the `tool_call` turn.

**Requested: `change.patch`.** A non-baseline variant should include a unified diff of the edited harness files, cut against our real source paths. Without it, the Harness Changes panel in the report has no diff view.

**Requested: snapshots.** Add `<name>.before.<ext>` and `<name>.<ext>` for each file that you edited. The cumulative diff against baseline depends on these pairs.

**Optional: `summary.json`.** It can be left out, in which case the builder falls back to the first line of `change.md`. If you add it, the fields are `description`, `label`, `target` and `suspicious`. Since this variant edits the system prompt, `target` would be `"system_prompt"`.